**I administer Claude for our organization. If I switch on the write features of the Microsoft 365 connector, is that enough for members to start using them?**

That switch is only one of two required approvals. The write tools in Claude's Microsoft 365 connector, which let Claude do things such as send email and update files, need both before members can use them. A Microsoft Entra administrator has to consent to the updated permission set, and an admin has to turn the tools on for your organization. If the Entra consent hasn't been given, turning the tools on doesn't meet the requirement, and the consent alone doesn't meet it either.